A coding agent that calls many tools in a row gains from reasoning through multistep problems and from reflecting once each tool has returned, since those are the places where thinking helps most. The developer does not have to decide how much reasoning each request needs. On Claude 4.6 and later models and on Claude Mythos Preview, the Claude API can let the model make that call. The feature is adaptive thinking, recommended for multistep tool use, complex coding, and long-horizon agent loops, and requested with `thinking: {type: "adaptive"}`.